One `compliance_api_accessed` activity is recorded per qualifying request to the Compliance API's Security posture endpoint, `GET /v1/compliance/organizations/{organization_id}/security_posture`. A request qualifies when all of these hold:

- It uses either a key for the parent organization or a key for a single organization on Claude Enterprise.
- It passes the key check, the scope check (`read:compliance_org_data` or `read:org_audit`), and the version check on the required `anthropic-version` header.
- It carries no query parameter.

The outcome of the request, success or failure, does not affect the recording once these conditions are met.